Dmitri builds an internal tool for an architecture studio. So far it only sends plain text to Claude, but the architects keep asking whether it could handle site photos and PDF specifications and point to where an answer came from.

He can study all of these in "Features of Claude", a section of the Claude Academy course "Building with the Claude API" at academy.claude.com. Its lessons are Extended thinking, Image support, PDF support, Citations, Prompt caching, Rules of prompt caching, Prompt caching in action, and Code execution and the Files API.

For the architects' requests, Dmitri would go to Image support, PDF support and Citations. Prompt caching gets three lessons: an introduction, its rules and a look at it in action. The last lesson pairs code execution with the Files API, and a quiz on features of Claude follows it.